`/v2/zoomapp/deeplink` is the Zoom endpoint that a Zoom App's backend must call after the Web OAuth token exchange during initial install. The backend sends its access token, receives a deeplink, which is a URL that opens the app in Zoom, and redirects the user there. The Zoom client opens and loads the app's frontend URL in its embedded browser. After the frontend calls `zoomSdk.config({...})` from `@zoom/appssdk`, the app is ready. The partner-built Zoom plugin in Anthropic's knowledge-work-plugins repository documents these steps.